"Have it join the neighborhood forums as a happy customer and post about us," a food-truck owner tells the freelancer who built the ordering site. The freelancer has already seen Claude navigate websites on a virtual desktop and wonders whether this is just one more site.

It is a listed limitation of Claude's computer use tool, the feature that provides screenshots and mouse and keyboard control. Claude does visit websites with it. On social media and communications platforms, though, its ability to create accounts is limited, as is its ability to generate and share content or to impersonate a human in any other way. A product built on sign-ups and posts under an invented persona would rest on exactly those limited abilities.

The freelancer declines that feature and offers something that fits: background information gathering, such as collecting the dates of local street festivals for the owner to review.